At an online retailer, developers reach models through a company gateway set in `ANTHROPIC_BASE_URL`. One backend developer notices that the model picker in Claude Code used to show the gateway's models, and after an update the list no longer fills in by itself.

The behavior changed in Claude Code 2.1.129. In versions 2.1.126–2.1.128, discovery was automatic: the `/model` picker listed models from the `/v1/models` endpoint of an Anthropic-compatible gateway. Release 2.1.129 made that discovery opt-in, so it happens only when a user asks for it with an environment variable:

```bash
CLAUDE_CODE_ENABLE_GATEWAY_MODEL_DISCOVERY=1 claude
```

He sets the variable to `1`, starts Claude Code and opens `/model` to see the gateway's models again.